**Q: A session crashed, so I archived it and expected its storage back within the hour. It's still there a day later. Self-hosted Claude Managed Agents, Docker Compose.**

That's expected. A session that ended by a failure keeps its volume until 7 days after its last turn, even if you archive it. The Docker Compose stack removes a volume and every file in it on this schedule:

- Archived session: within about 1 hour.
- Deleted session: within about 2 hours.
- Idle session with no tool call waiting: 7 days after its last turn.
- Session ended by a failure, archived or not: 7 days after its last turn.

One case has no clock. While a session waits for your client or a worker to answer a tool call, its volume stays for the whole wait.